# Tracing the network rule that blocks a Claude Tag credential

Two similar codes in the Claude Tag API (beta, Claude Enterprise only) reject a host in a Bundle credential's `allowed_hosts` or `auth.token_endpoint`. Both have status `400`, so tell them apart first.

`credential_host_not_allowed` concerns a host that no credential may reach, for example one of Anthropic's own. Drop the host.

`credential_host_restricted`, on a credential request, concerns a domain entry, which the message calls a network rule. The entry blocks requests to the host or holds them for approval. It may sit in any Bundle, including one that is attached somewhere else, and a block limited to certain methods or paths is enough to cause the error.

When the credential can work without the host, drop it and stop here. When it can't:

1. List the organization's Bundles and read the domain entries of each.
2. Find a block entry that matches the host. An entry that requires approval shows up as a block entry too.
3. Decide whether lifting the block is safe everywhere that the entry's Bundle applies. Continue only if it is.
4. Update the entry so that it lists just the hosts that must remain blocked. A wildcard that covers your host is replaced by those hosts. Delete the entry if no host needs to stay blocked.
5. If the API refuses the change, make it in claude.ai.

A search can come up empty, because Bundles that Claude Tag manages aren't listed by the API. Look for the entry in claude.ai next, and ask your Anthropic account team if it isn't there either.